**Building a train timetable tool, with failure handled**

A Go developer has written a handler function, `departuresHandler`, that lists departures, and wants Claude to be able to call it through the beta tool runner. The tool also needs a name and a description, which are passed ahead of the handler. Since construction may return an error, the program stops before using a tool that was not built:

```go
trainTool, err := toolrunner.NewBetaToolFromJSONSchema("get_departures", "List departures from a station", departuresHandler)
if err != nil {
    log.Fatal(err)
}
```

The Anthropic Go SDK function doing this is `toolrunner.NewBetaToolFromJSONSchema`.